**Q: Our internal MCP server only speaks plain HTTP. Is that a blocker for a Claude Enterprise tunnel?**

It isn't. A route in a Claude Enterprise MCP tunnel pairs a name of your choosing with one Model Context Protocol (MCP) server's internal URL, and that URL may be HTTP or HTTPS.

Know what you are accepting, though. The tunnel's TLS encryption protects each request from Anthropic as far as the proxy (`mcp-proxy`) running in your network. With an `http://` route, the remaining hop from the proxy to the MCP server is unencrypted, even though the connector URL in claude.ai begins with `https://`.